The author of a coding agent sees cached reads collapse to nothing once plugins begin loading tools mid-session. Guessing at the cause is unnecessary with cache diagnostics on Claude's Messages API. Sending the prior response's `id` as `diagnostics.previous_message_id` makes the API name the first point where the two requests differ.

When `cache_miss_reason.type` is one of the `*_changed` values and `usage.cache_read_input_tokens` is low or zero, the request changed, and `type` names what to fix:

- `model_changed`: hold the model constant within the conversation.
- `system_changed`: keep the system prompt byte-stable.
- `tools_changed`: send the same tools in a fixed order with deterministically serialized schemas.
- `messages_changed`: treat history as append-only.

For this agent the likely result is `tools_changed`, which calls for one stable tool list on every turn. Only the earliest divergence is reported, so another may appear afterward.